One quick way to get a single upgraded project's ID for the project tag endpoints (beta) needs only the address of the project in claude.ai. No field connects that ID to the ID of the archived classic project, but the URL shows it directly. Start copying right after `/project/`, and stop before a question mark if the URL includes one. What lies between those two points is the upgraded project's ID.